Inside each `choices[]` entry, the OpenAI SDK compatibility layer for the Claude API treats seven fields in two ways. Five are fully supported: `finish_reason`, `index`, `message.role`, `message.content` and `message.tool_calls`. The other two, `choices[].message.refusal` and `choices[].message.audio`, are always empty. This Python call through the OpenAI SDK prints two of the supported fields:

```python
import os

from openai import OpenAI

client = OpenAI(
    api_key=os.environ.get("ANTHROPIC_API_KEY"),
    base_url="https://api.anthropic.com/v1/",
)

response = client.chat.completions.create(
    model="claude-opus-5-6",
    messages=[{"role": "user", "content": "List three colors."}],
)

print(response.choices[0].finish_reason)
print(response.choices[0].message.content)
```